# Two companies, two clouds: comparing EFS setup side by side

Companies can offer Enterprise Frontier Safeguards (EFS) to customers on Claude Platform, and also on Claude Platform on AWS and Claude Models on Google Cloud (Anthropic managed). The latter two have a setup path of their own that leans on the Anthropic account team. Two imagined approved companies show what the path shares and where it splits.

**Larkfield** builds a document tool on Claude Platform on AWS. It wants one user profile for its whole application.

**Orrin Labs** runs a research assistant on Claude Models on Google Cloud (Anthropic managed). One of its customers wants to use its own bucket and key.

| Stage | Larkfield | Orrin Labs |
| --- | --- | --- |
| Where the admin starts | Verification Portal | Verification Portal |
| Instructions for the terms | The Claude Platform on AWS set | The Claude Models on Google Cloud (Anthropic managed) set |
| Option to raise with the account team | Single user profile | Customer's own bucket and key |
| When to raise it | Before creating any user profiles | Before the customer creates anything |

The second row differs because of the platform. Each platform has separate instructions for accepting the EFS terms, and the admin picks the matching set after the portal opens.

The last two rows differ because of what each company chose to build. Both ask-first rules hold on both platforms. If Larkfield later gains a customer that wants its own bucket and key, it asks the account team for the steps before that customer creates anything. If Orrin Labs prefers a single user profile, it needs to ask while it has not yet created any user profiles.